**TLS-intercepting proxies and Claude Desktop on 3P**

A TLS-intercepting proxy presents its own certificate authority (CA) to the devices behind it. Claude Desktop on 3P (third-party inference) trusts the operating system's certificate store, so the app accepts the proxy's CA when the OS trusts it. On macOS, the app also configures the agent, the Claude Code engine that runs every session in the Claude and Code tabs, to trust the System keychain in addition to the bundled CA roots. A corporate CA installed in that keychain normally works without extra setup.